The maximum gain of a fix in eval hill-climbing, the loop of editing a Claude-powered app and rerunning a fixed eval, equals the score now lost by the cases that show the targeted behavior. The analyzer subagent that proposes changes makes this bound explicit: it states how many cases show the behavior and how much of the target metric the behavior costs across them. If even a complete fix would land inside the noise floor (the score movement due to chance), the analyzer says so instead of proposing a change.